**Our Managed Agents job runs overnight from a Java scheduler with nobody watching. If a tool call pauses for approval, can the code just allow it so the run keeps moving?**

Deny it. The choice between allow and deny is logic that you write, for instance a function named `approve(event)`, which the Anthropic Java SDK does not supply. That function either asks a person or applies a rule of your own, and it should deny when the run is unattended.

```java
// unattended, approve and event come from your own code
boolean allow = unattended ? false : approve(event);
var result = allow
    ? BetaManagedAgentsUserToolConfirmationEventParams.Result.ALLOW
    : BetaManagedAgentsUserToolConfirmationEventParams.Result.DENY;
```

The denial still has to be sent. Put `result` and the paused call's `id()` into a `BetaManagedAgentsUserToolConfirmationEventParams` event, because the session is waiting for that confirmation.